A parking-garage operator's rate calculator lives on GitHub, and its developer wants an agent to work on the code. He was about to put a clone command and a token into the agent's prompt. Claude Managed Agents (beta) can mount the repository instead, through a session resource of type `github_repository`. In PHP it is an array with four snake_case keys, placed in the `resources` list when the session is created:

```php
$session = $client->beta->sessions->create(
    agent: $agent->id,
    environmentID: $environment->id,
    asyncTools: ['type' => 'enabled'],
    vaultIDs: [$vault->id],
    resources: [
        [
            'type' => 'github_repository',
            'url' => 'https://github.com/org/repo',
            'mount_path' => '/workspace/repo',
            'authorization_token' => 'ghp_your_github_token',
        ],
    ],
);
```

`url` says which repository, `mount_path` says where it is mounted, and `authorization_token` carries the GitHub token. The vault in `vaultIDs` is a credential store that holds the GitHub MCP server's credential.